A game studio's tools programmer passes a short list of pre-approved tools to his asset-renaming agent. He assumes the list replaces whatever the repository already permits, yet the agent still runs calls that the team's shared file allows.

In the TypeScript Agent SDK, permission rules passed in the `allowedTools` or `settings` options add to the rules in the local (`.claude/settings.local.json`), project (`.claude/settings.json`) and user (`~/.claude/settings.json`) files. They do not replace them. Single values work differently: for most of them, Claude Code takes the one in `settings` over the files. A managed policy setting for the same key generally still wins.

To keep those three files' rules out, he stops loading the files:

```typescript
import { query } from "@anthropic-ai/claude-agent-sdk";

const result = query({
  prompt: "Rename the texture files",
  options: { settingSources: [] }
});
```